A solo founder, Kenji, wants one small function that his whole server can call whenever it needs a valid Zoom credential, without contacting Zoom more often than necessary. The oauth skill of the partner-built Zoom plugin in Anthropic's knowledge-work-plugins repository shows such a function, `getToken`, for S2S (server-to-server) OAuth and Chatbot access tokens:

```javascript
const getToken = async () => {
  // Check cache first
  let token = await client.get('zoom_access_token');
  
  if (!token) {
    // Request new token
    const response = await axios.post('https://zoom.us/oauth/token', ...);
    const { access_token, expires_in } = response.data;
    
    // Cache with TTL (10 second buffer before actual expiration)
    await client.setex('zoom_access_token', expires_in - 10, access_token);
    
    token = access_token;
  }
  
  return token;
};
```

The `client` is a Redis client, created with `redis.createClient()`. The function first checks Redis. Only if no token is cached does it POST to `https://zoom.us/oauth/token`, read `access_token` and `expires_in` from the response, and cache the token. The example leaves the remaining request arguments as `...`, which Kenji has to fill in.